**Q: I'm reading through the computer-use-best-practices code in Anthropic's claude-quickstarts and keep seeing `cfg.something`. Where is that defined, and are settings scattered across files?**

They are kept in one place. All tunable settings are fields on a dataclass named `Config` in `constants.py`. The active instance of that dataclass is `constants.cfg`, and the rest of the codebase reads values as `cfg.<field>`, so there is one source of truth. When you want to know which knobs the quickstart offers, `constants.py` is therefore the file to open. Changing a value does not require editing it, though: any field can be overridden through a TOML file named by `CU_CONFIG` or through a `CU_<FIELD_NAME>` environment variable.